**Q: I've written plenty of long initiation reports. Should a quarterly note under Anthropic's earnings-analysis skill cover the business in the same depth?**

No. The best-practices guide in that skill (earnings-reviewer plugin, GitHub repository anthropics/financial-services) says an earnings update should be concise and focused on the quarterly results. Writing an initiation-length report is listed as a mistake, and so is rehashing basics: "Don't spend 3 pages explaining what the company does". The guide asks for two additions beyond the reported numbers. The update should reference management commentary from the earnings call rather than analyzing only the press release, and if similar companies have already reported, it should note how the company performed relative to them.